**I was under the impression that fast mode and adaptive thinking don't exist when Claude is billed through Google Cloud. Is that right?**

Not for Claude Models on Google Cloud (Anthropic managed). This offering is the Claude API run by Anthropic, with Google Cloud handling access and billing, and it includes both fast mode and adaptive thinking.

Its thinking support also covers extended thinking, interleaved thinking, preserved thinking and turning thinking off. Progress updates and thinking titles are available in beta. Effort is supported too, while per-message effort and task budgets are beta features.

Availability on the offering doesn't tell you which models support a feature. For that, check **Availability** on the page for fast mode, adaptive thinking or whichever feature you intend to use.